# A letter to a new teammate about agent secrets

Welcome aboard. You asked where the passwords go in our Claude Managed Agents setup (a beta feature, header `managed-agents-2026-04-01`), so here is the long answer.

Each secret belongs in a vault, the store that Managed Agents uses for credentials. We attach a vault by passing its ID in `vault_ids` when we create a session or a deployment. Never paste a key into a system prompt, an agent definition or a message. Before you add a credential, ask whether the agent needs it at all. If our application holds the key and makes the call itself, the way a support application can run an order lookup for its agent, the vault needs no entry for that API.

An environment variable credential, which is not available with self-hosted sandboxes, shows sandbox code a placeholder. The real value is swapped in only on outgoing HTTPS requests to hosts the credential allows. Set the credential's `networking` to `unrestricted` and that becomes any host the environment lets the sandbox reach. A service that returns the secret, such as an endpoint that echoes request headers, puts it where the model can reach it.

Something similar happens with token exchanges. When sandbox code uses a stored secret to obtain a token, that token comes back unredacted. Fetch third-party tokens yourself and put them in the vault. At the issuing service, trim each key to the permissions the agent needs, because the agent can do whatever the key permits.

One kind of credential stays out even with a vault: a Claude API key or Claude API access token. Sandbox code could call the Claude API with it directly, starting or deleting sessions or using web search and web fetch, and the agent's tool settings, approvals and budget would not apply. In a `limited` environment, those calls work only if `allowed_hosts` lets the sandbox reach `api.anthropic.com`.